One key can download plugin archives across every organization under a parent, provided each target organization has access to Anthropic's Plugins API (Claude Enterprise only). The key must have the `read:org_audit` or `read:compliance_org_data` scope and must have been created for all of the parent's linked organizations. Its reach includes plugins in members' personal marketplaces. The caller picks the child organization by its UUID or its `org_`-prefixed ID and passes that value to the Download Plugin Version Archive endpoint in the `organization_id` query parameter.